Someone on a Pro, Max, Ultra, Team or Enterprise plan who uses Claude Desktop on a Mac, has Claude in Chrome, and holds an individual, family or business 1Password plan meets the plan and platform conditions for letting Claude sign in with saved logins. That capability is the beta named 1Password for Claude. Team and Enterprise members should expect it to start out disabled, because off is the default on those two plans.